**Bullets inside tags: overkill for a summary?**

*Plain bullets read fine to me. What do I gain by having Claude wrap each part of a sublease summary in tags like `<parties involved>`?*

You gain output that code can take apart. When your prompt asks Claude to nest each part of the summary inside its own XML tags, a post-processing step can pull any one section out on its own:

```python
import re

match = re.search(r"<parties involved>(.*?)</parties involved>", sublease_summary, re.S)
```

Here `sublease_summary` is the text Claude returned. The tags also give every summary the same pattern, so the first agreement and the five-hundredth are laid out alike. Nothing ties you to the sublease headings, either: adapt the tag structure to the sections your own use case calls for.